The time interview is Step 4 of the Claude for Manufacturing `onboarding` skill. It begins with per-source timezones and whether timestamps are zone-aware or naive. It then moves on to the shift pattern, the production-day boundary, cross-midnight attribution and the plant's definition of planned production time. The skill describes this as "the highest-risk configuration in the plugin" and keeps the full procedure, including how to read each result, in `reference/time-config.md`.